**With the `@zoom/rtms` SDK, can one webhook handler join streams for meetings, webinars and Video SDK sessions alike? I assume I don't need to branch on the ID type.**

Correct. The Realtime Media Streams (RTMS) quickstart in the Zoom plugin for Claude notes that the SDK accepts both `meeting_uuid` and `session_id` transparently, so the same `client.join(payload)` call serves each case. The app registers `rtms.onWebhookEvent`, ignores everything except the three start events, creates a client and joins. Media callbacks are registered on the client before the join.

```javascript
import rtms from "@zoom/rtms";

const RTMS_EVENTS = ["meeting.rtms_started", "webinar.rtms_started", "session.rtms_started"];

rtms.onWebhookEvent(({ event, payload }) => {
  if (!RTMS_EVENTS.includes(event)) return;

  const client = new rtms.Client();

  client.join(payload);
});
```